**How finely can administrative access be divided?**

Kenji administers Claude Enterprise for a university research office. He wants a coordinator to update the billing address but not touch seat counts, and he is hunting for a switch that controls that single field.

No such switch exists. On the Permissions tab of a custom role (Organization settings > Roles), each admin permission area takes one of three levels:

- **No access:** the area doesn't appear in the member's organization settings.
- **Can view:** read-only access. Analytics is the exception, since its "Can view" isn't read-only and it has no "Can manage" level.
- **Can manage:** full read and write access, with view access included.

A grant covers all of View or all of Manage for the area, never individual pages or settings. Setting Billing to "Can manage" therefore gives the coordinator both addresses and seats. These levels apply only to members whose role is "Custom."